To send people who sign in with an `example.gov` address to one Claude for Government organization, a tenant administrator needs a condition on the address's domain. The match is exact, and the only values on offer are the tenant's verified domains, with no free-text entry. This kind of sign-in rule is the email domain rule. An administrator who wants to sort people by group should add a provisioning rule, the rule type that works on SCIM-synced directory groups.